**Anything I need to back up before dropping our new CA files onto the tunnel's Compose host?**

Yes, the old pair. On a Docker Compose install of a Claude Enterprise MCP tunnel that uses a certificate authority (CA) and key you supplied, the issuing command overwrites the files in `data/own-ca/` before setup runs. Read the old certificate with `sudo cat data/own-ca/ca.crt` and store it in your secrets manager alongside the old `ca.key`. Do that only before the first run. Going back requires both files, so keep them until the old CA is revoked.

Then run this from the deployment directory, on the first host if you added hosts, with `/path/to` replaced by the new CA's directory:

```bash
sudo install -m 0400 -o 65532 -g 65532 /path/to/ca.crt /path/to/ca.key data/own-ca/ &&
  docker compose run --rm -T setup
```